**Q: I was handed a ticket to "upgrade to anthropic v1" for our Python service, but the project turns out to be on 1.x already. Is there anything left for me to do?**

The dependency needs no bump, so skip that step. What remains of the 0.x to 1.x upgrade of the `anthropic` Python SDK is a cleanup of call sites, meaning the places where your code uses the SDK.

Check for leftovers from 0.x, such as `completions.create` from the removed Text Completions API or imports of the removed `LegacyAPIResponse` class. With 1.x installed, `pyright` or `mypy` flags nearly all of the edits that are still needed.